Price quotes at a print shop come from Claude Sonnet 5.5 at `high` effort, with JSON requested in the prompt because structured outputs (schema-matched response text) can't be used there. Replies often walk through paper and ink costs before the JSON. The developer wants bare JSON but fears that more effort means far more tokens.

It is worth trying `xhigh` effort, a higher level of the setting that controls how much the model thinks, together with adaptive thinking. Claude Sonnet 5.5 then works the problem out in its thinking and nearly always returns the JSON alone.

In this prompt-requested case, total output tokens stay about the same as at `high`, because the working moves from the response text into the thinking. "Nearly always" leaves exceptions, so a parser that keeps the last JSON value remains useful. The `between_tools` thinking type returns a 400 error at `xhigh`.